**Picking your computer and folder from a phone or browser**

You are away from your desk and want Claude Code to begin work in a folder already made available on your computer, which must be awake. On a phone, the Claude app's **Code** tab has a **Devices** list: tap the computer, then select the folder. In a browser, the environment selector at claude.ai/code lists computers and folders under **Remote Control** and computers under **Other machines**; if you picked a computer, clicking the folder next to the selector changes folders. Then write the first message. The result is a Remote Control session that runs locally on that computer.